**Worked example: a model, a memo and a deck from one CSV in Claude**

An analyst has a CSV of quarterly sales and needs three deliverables from it. She uses code execution and file creation, the Claude feature that runs code in a private computing environment to produce Excel, PowerPoint, Word and PDF files. It is available on the Free, Pro, Max, Ultra, Team and Enterprise plans.

She uploads the CSV, which must fit the 30MB maximum per file, and writes:

```
Create a financial model in Excel from this CSV, write a Word memo
summarizing it, and generate a PowerPoint to share the results.
```

One conversation is enough for the whole job. Claude can handle multiple files in a single chat, so she does not need separate chats for the spreadsheet (.xlsx), the memo (.docx) and the slides (.pptx). This is what makes comprehensive multi-file reports and analyses possible in one place.

She downloads the spreadsheet first, checks its formulas, and asks several follow-up questions about the trends. Later she goes back for the memo and the presentation. They are still there, because the files Claude creates remain available for download throughout the conversation.

The request does have a cost. Code execution and file creation draws from the same usage limits that her Claude plan offers for everything else, and creating files uses more of that limit than normal chats with Claude do. When she only wants a figure explained, she asks for an answer in the chat, and she requests a new file when she needs a document to share.